**Time (MCP reference server)**

Time is one of the current official Model Context Protocol (MCP) reference servers, the group that demonstrates core MCP features and SDK usage. What it provides is time and timezone conversion capabilities. The implementation of the Time server is in the `src/time` folder of the `modelcontextprotocol/servers` repository on GitHub, beside servers such as Git and Memory.